**Q: Every month I total our Claude Chat and Cowork spend in a spreadsheet, and lately it keeps shrinking even though people seem as busy as ever. We're on Team. Did usage really fall?**

Check whether your total is missing a line. As members get access to the new unified Claude experience, which combines chat and Cowork, their usage is reported under Chat and Cowork unified and no longer under Chat or Cowork. A sum of only the two older lines will seem to drop as members move over. Whenever you add up spend, tokens, or messages for Chat and Cowork, include Chat and Cowork unified as a third item. Headcount is different: use the overall active users count for that.